# Troubleshooting: a Claude Code managed settings file doesn't seem to apply

**Symptom.** You deployed `managed-settings.json`, the file form of the managed settings an organization pushes to developers' machines, and Claude Code does not behave as the policy says.

**Check whether the file is listed.** Run `/status` inside Claude Code in a terminal on the affected machine. A file that applies produces this line:

```text
Setting sources: Enterprise managed settings (file)
```

Hold any wider rollout until one machine shows it.

**If the line is missing, check the path.** The file must be named `managed-settings.json` and sit in the system directory for the operating system. On Windows the full path is `C:\Program Files\ClaudeCode\managed-settings.json`. On macOS it is `/Library/Application Support/ClaudeCode/managed-settings.json`. Linux and WSL both use `/etc/claude-code/managed-settings.json`. Claude Code reads file-based settings at startup and reloads them when a file changes.

**Check for a second policy.** The machine may also receive server-managed settings, an MDM or OS-level policy, or a Windows `HKCU` registry value. When several mechanisms deliver a policy to one machine, the default is that Claude Code uses one and ignores the rest, so your file may be among the ignored sources. An opt-in exists that applies every source.

**If the line is present but one value looks different.** User, project, local and `--settings` values cannot override managed settings, because Claude Code applies the managed level above all of them. However, a few security-sensitive exceptions let a stricter value from a lower level still count. If the behavior is tighter than your policy, check whether one of those exceptions is involved.